**Where does the Claude SDK cache the access token for a profile, and who can read it?**

In the profile's credentials file, `<config_dir>/credentials/<profile>.json`, where `<config_dir>` is the Anthropic configuration directory and `<profile>` is the name of the configuration profile. For a profile named `production` on Linux with the standard location, that is `~/.config/anthropic/credentials/production.json`.

The file contains `version`, the cached `access_token`, and `expires_at`. For interactive sign-in it also contains a `refresh_token`.

Treat it as a secret. The SDK writes it with mode `0600`, meaning read and write access for the file's owner only. Don't confuse it with `<config_dir>/configs/<profile>.json`, which is the non-secret half of the profile and the one that is safe to commit or build into an image.